**Where in the Console is HIPAA readiness turned on, and who can do it?**

It is on the Data privacy page of the Claude Console, at `platform.claude.com/data-controls/privacy`. For eligible organizations, an organization admin reviews and executes Anthropic's standard BAA (business associate agreement) there, which enables HIPAA-ready access to the Claude API directly.

Two situations take a different route:

- You can't open that page or can't find the option: ask an organization admin to enable HIPAA readiness for you.
- Your organization requires a negotiated BAA in place of the standard one: contact the Anthropic sales team at `https://claude.com/contact-sales`.